**What to do with an undecided translation question**

A batch of translation work should not stall on a question that nothing has settled, since a marker that can be searched for later is the better outcome. So when both the migration rulebook and the gap inventory leave a question open, Claude picks the target language's most conservative representation, adds a TODO marker that grep can find, and continues with the batch. Anthropic's Claude Code Migration Kit lists this in its CLAUDE.md as the standing rule "Unknown is an answer."